**Why did `ping` get special treatment when other MCP server requests were tied to client requests?**

Its purpose is different. MCP proposal SEP-2260 (created 2026-02-16) describes sampling, elicitation and list roots as requests nested within other operations, while `ping` is primarily a keep-alive and health-check mechanism.

On Streamable HTTP, pings enable a server to maintain SSE streams for extended periods when it has no notifications or requests to send. The proposal also said that future transport implementations will remove the need for dissociated pings, meaning pings unconnected to any client request. It added that Streamable HTTP implementations SHOULD prefer transport-level SSE keepalive mechanisms for idle connections, with `ping` kept for protocol-level responsiveness checks. The current Model Context Protocol specification is authoritative for anything that changed afterward.